People who keep their calendar in Google Calendar, and people who keep it in Microsoft Outlook, are both covered by the same scheduling listing in the Claude marketplace. That listing belongs to Reclaim.ai, and it states support for each of the two services as part of its offer of time management inside Claude.